**Q: When a refresh token runs out, my auth server sends back an error format I made up myself. Does Claude care what that error looks like for an MCP connector?**

It does matter, so replace the custom format. When a refresh token expires, your authorization server should respond with RFC 6749-compliant error codes. Refresh failures are among the most common causes of the Claude connector error "Authorization with the MCP server failed," which people can see on claude.ai or in the desktop app, for both custom and directory connectors. Look at what your authorization server returns when it receives an expired refresh token, and make sure the error code complies with RFC 6749.